**Q: My MCP client implements every registration method. Which one goes first?**

Pre-registration comes first. The MCP authorization specification (version 2026-07-28) says clients supporting all options SHOULD follow this order:

1. Use pre-registered client information for the server if the client has it.
2. Use Client ID Metadata Documents (an HTTPS URL as the client ID, pointing to JSON metadata) if the authorization server's metadata indicates support through `client_id_metadata_document_supported`.
3. Fall back to Dynamic Client Registration if the authorization server supports it, shown by `registration_endpoint` in its metadata. This mechanism is deprecated as of 2026-07-28.
4. Prompt the user to enter the client information if no other option is available.